**Working samples that fill a memory store from a run**

Developers who want to see a background multi-agent run write into a memory store have two complete Claude Managed Agents (beta) examples to study, chosen by input. For turning past session transcripts into distilled memory, the Claude Cookbook has the recipe "Dreaming with a dynamic workflow". For turning a collection of documents into a wiki, GitHub hosts the quickstart "Knowledge wiki with a dynamic workflow" in the `anthropics/claude-quickstarts` repository. Each uses dynamic workflows, which Amazon Bedrock doesn't support because it lacks the `multiagent_20261001` type.